**A checklist with too many rows**

An IT developer at a ski-resort group drafts a rollout spreadsheet. The company has Claude Enterprise, with several Claude organizations linked together. For every one, she adds the same two tasks: connect the company login, and switch on the interface that reads activity records.

Both tasks collapse into a single row. The linked organizations are held by a parent organization, and these settings live there. Single sign-on is set up on the parent for all the linked organizations, whether they are Claude Console organizations (for building with the Claude API) or Claude Enterprise organizations (for Claude apps such as claude.ai). The Compliance API, which reads records for audits, is turned on once for the parent and applies to every linked organization.

Only some features work this way, so she keeps per-organization rows for anything she has not confirmed as parent-level.